**Can the privacy review wait until after I've exported a log sample for my Claude app's eval?**

No, the order is the other way around. Before any transcript or log sample is pulled, confirm that the data is usable in practice by settling two points:

1. Will a retention policy force you to delete it?
2. Does it contain PII (personally identifiable information) that can't sit in a repo?

A yes on either point means the raw data shouldn't be copied into the repo. Three workarounds remain: commit only identifiers and have the eval runner fetch inputs when it runs, have the data's owner pull and anonymize a sample, or rewrite each input as a synthetic case with the same shape and difficulty.